**Anatomy of a pipeline: what passes through each stage of a Claude stream in Java**

Every stage of the Anthropic Java SDK pipeline below sees a narrower kind of value than the stage before it. Following that narrowing explains why the stages stand in this order.

```java
MessageCreateParams params = MessageCreateParams.builder()
    .model("claude-opus-5-6")
    .maxTokens(64000L)
    .addUserMessage("Write a haiku")
    .build();

MessageAccumulator accumulator = MessageAccumulator.create();
try (StreamResponse<RawMessageStreamEvent> streamResponse = client.messages().createStreaming(params)) {
    streamResponse.stream()
        .peek(accumulator::accumulate)
        .flatMap(event -> event.contentBlockDelta().stream())
        .flatMap(deltaEvent -> deltaEvent.delta().text().stream())
        .forEach(textDelta -> System.out.print(textDelta.text()));
}
Message message = accumulator.message();
```

The request comes first. A builder produces the `MessageCreateParams` that `createStreaming` accepts: the model is `claude-opus-5-6`, the output limit is the `long` literal `64000L`, and `addUserMessage` supplies the prompt before `build()` completes the object.

| Stage | What it receives | What it does |
|---|---|---|
| `peek` | every `RawMessageStreamEvent` | hands the raw event to the accumulator |
| first `flatMap` | every `RawMessageStreamEvent` | keeps what `event.contentBlockDelta()` yields |
| second `flatMap` | delta events | keeps what `delta().text()` yields |
| `forEach` | text deltas | prints the string from `textDelta.text()` |

A delta is one incremental piece of the reply. By the last row only text deltas remain, which suits the console. `MessageAccumulator`, the SDK helper that assembles the final message from the events, has a wider job. Its result carries the content, the tool calls, the stop reason and the usage, so it works from the raw events. That is the reason `peek(accumulator::accumulate)` sits above both `flatMap` filters.

One pass therefore serves two purposes: the haiku appears on screen as it arrives, and the complete `Message` is available afterwards. The final call throws unless the stream was read to its end.